**I only clicked unpause on a deployment. Why is that an "edit"?** *Its configuration is identical to the file, yet `ant apply` exits with `refusing to apply`.*

`ant apply`, which syncs Claude API resources with files in your repository, counts a deployment's pause state as a change made outside those files. Three events since the last apply lead to a refusal: someone paused the deployment, someone unpaused it, or the server paused it automatically after a failed run.

Verify that nobody changed anything else on your resources, because `--force` would overwrite those changes as well. Then pass it for this one apply:

```bash
ant apply --force
```

The flag clears the refusal and doesn't unpause anything. A deployment that is paused when you force the apply is still paused afterward.